**How should I vet the switch from a thinking budget to adaptive thinking before production traffic hits it?**

Take a sample of real requests and run them with the new settings: `thinking.type` set to `"adaptive"` and an `output_config.effort` level in place of `budget_tokens`. Then set the results beside those you got earlier from extended thinking, and compare three things:

- the quality of the answers
- latency
- `usage.output_tokens_details.thinking_tokens`

Look at `stop_reason` during the run too. A value of `max_tokens` calls for a higher `max_tokens` or a lower effort level. If you're also moving to a Claude 4.7 or later model, testing first carries extra weight, since those models reject `"enabled"` and have no rollback to extended thinking.